Compacting again is supported by on-demand compaction, the Claude API beta (header `compact-2026-09-04`) that summarizes a conversation on request. A history whose first item is a `compaction` block can be sent with the `compaction` parameter once more. The block that comes back summarizes the old summary together with everything after it. Later requests carry the newest block only.

```python
summary = client.beta.messages.create(
    model="claude-opus-5-6",
    max_tokens=16000,
    betas=["compact-2026-09-04"],
    messages=history,  # already begins with a compaction block
    compaction={"type": "summarize"},
)
```